A coworking space's member assistant has 70 tools hidden in a catalog that Claude looks through on demand. Its system prompt covers tone and opening hours but never mentions what the catalog holds, and nobody checks which tools get found.

Two practices are recommended with the Claude API's tool search tool. The first is a system prompt section that describes the available tool categories. A model sentence is "You can search for tools to interact with Slack, GitHub, and Jira." The coworking version could read "You can search for tools to manage desk bookings, printing, and visitor passes."

The second is to monitor which tools Claude discovers and refine descriptions accordingly. Discovered tools appear in the `tool_references` array of each `tool_search_tool_result` block, so the developer can log every `tool_name`. If visitor questions keep returning empty arrays, the visitor tools need keywords closer to members' wording.